**Q: Prerequisites for Claude login, in order? Two teams are involved: one owns the connector, one owns the website.**

First, have a Claude Console organization on the first-party Claude API (`api.anthropic.com`). Signing in with Claude, currently a Beta Service, requires one on the developer's side.

Second, register your product as an OAuth app. Registration gives you the app's client ID.

Have the two teams coordinate on that second step instead of each doing it separately. You register one OAuth app, and the connector and the product both use it, so the connector team and the website team work from the same registration. That new app begins in testing, with sign-in open to its test users only.